Enterprise Frontier Safeguards (EFS) on Claude Models on Google Cloud (Anthropic managed) relies on two Google Cloud services. The customer-owned bucket, which this beta Zero Data Retention offering requires, is in Google Cloud Storage. Customer-managed encryption keys (CMEK) are in Google Cloud KMS. These details are for the Anthropic managed version, which is distinct from Claude Models on Google Cloud (Google managed).